**Q: Half my week is policies, handbook edits and one-off pay questions. What does the employment-legal plugin have for that kind of work?**

Three skills in Anthropic's Employment Counsel Plugin (`employment-legal` in anthropics/claude-for-legal) match that list. Two of them take an argument:

```
/employment-legal:policy-drafting [topic]
/employment-legal:wage-hour-qa [question]
```

`policy-drafting` drafts a policy on the topic you give it and adds state supplements where they are needed. `wage-hour-qa` answers wage/hour questions, or general employment questions, with awareness of the jurisdiction involved.

For handbook edits there is the handbook-updates skill. It diffs your proposed changes against the current handbook and flags the impact on state supplements.